Ahead of the staged rollout that starts December 14, 2026, sandbox code that validates an OAuth credential for MCP is already turned away by the Claude API. It receives 400 when the session's organization owns the key, and either 400 or 403 otherwise. Creating or updating that kind of credential with a `refresh` block included (`Refresh` in C# and Go) is already refused too, with 403 regardless of key owner. The credential type is the `mcp_oauth` vault credential, and the setting is a `limited` cloud sandbox in Claude Managed Agents (beta).